Elena, a data scientist, has misplaced the secret string for her Claude API key. She still has the key's ID and asks her administrator whether a lookup by ID could give the secret back.

It can't. The Claude Admin API's Retrieve API Key endpoint looks up a single key in the organization by ID:

```http
GET /v1/organizations/api_keys/{api_key_id}
```

This endpoint never returns the key's secret value. It requires an Admin API key and is intended for programmatic key management, so even the administrator's call would return information about Elena's key without the secret.

Users who want to view or create their own API keys go to the API keys page of the Claude Console. The administrator sends Elena there to create a new key.